**`Sid` `AllowAnthropicCMEKCrypto`: the statement that gets the condition**

The statement with `"Sid": "AllowAnthropicCMEKCrypto"` is the one that changes when an AWS KMS key for Anthropic's customer-managed encryption keys (CMEK) is limited to specific workspaces. Replace it with the version whose `Condition` block contains the Anthropic organization ID and the workspaces' compartment IDs. One exception applies: if the key already protects data, the replacement isn't sufficient and the policy needs one more statement.